**If I just say "give me a TRES ledger link for USDC in Q1", is it true the skill wants Claude to come back with questions before building anything?**

That's correct when the request is ambiguous. The `tres-ledger-link` skill in the TRES Finance plugin for Claude Code tells Claude to ask before generating the URL, and it gives two examples close to yours: "USDC" when the organization has multiple USDC variants, and "Q1" with no year. The reason is that a wrong value silently produces a broken or empty view. The skill also limits the link to filters you explicitly requested. The TRES Finance dashboard supplies defaults for everything else, so additional parameters only add noise.